One cause of `invalid credential` in the log of a Claude Enterprise MCP tunnel client is a connect token that belongs to another tunnel. The fix is to replace the connect token. The old token is listed on the other tunnel's page, not on this one's. Revoke it there only if no install of that other tunnel uses it.